Developers who are building custom tools for AI models or creating data integration services for AI assistants should use the Zoom plugin's `zoom-mcp` skill. The same holds for specialized assistants that need tool discovery, for extending AI capabilities with external services via MCP (Model Context Protocol), and for enterprise AI solutions that need interoperable agent tooling. These five cases make up the MCP fit checklist in "APIs vs MCP Routing", a guide in the Zoom plugin in Anthropic's knowledge-work-plugins repository.